**NCMEC's CyberTipline and INHOPE**

The CyberTipline is the reporting system of the National Center for Missing & Exploited Children (NCMEC). US-based platforms with actual knowledge of apparent child sexual abuse material (CSAM) are legally required to report to it, and a platform gains access by registering with NCMEC. Anthropic's child safety guidance for developers tells platforms in other jurisdictions to consult local reporting requirements and notes that INHOPE maintains a directory of national hotlines. The guidance is not legal advice, so specific obligations are a matter for the developer's own counsel.